**Amazon S3 versus Google Cloud Storage: what a write failure costs under EFS**

With Enterprise Frontier Safeguards (EFS, in beta), Anthropic writes Sealed Safety Data (encrypted prompts, responses, and model reasoning) to a bucket you own. The two bucket types share some failure behavior and differ in their deadlines.

| | Amazon S3 | Google Cloud Storage |
| --- | --- | --- |
| Requests to the workspace | Keep working for a grace period of up to 24 hours; Anthropic might refuse them afterward | Same |
| Retries | For a limited time | Stop by about 72 hours after the request |
| Restore deadline | See deletion timing | Within about 46 hours of the request, keeping each workspace on the bucket, or the data can be lost |
| Deletion of unwritten data | About 72 hours after the request on Claude Platform; as early as about a day after it on any other platform | After retries stop; nobody can recover it |
| Fallback to Anthropic-managed storage | None | None |

On both bucket types, tell your Anthropic account team the moment you notice a failure.

The platform matters for S3. A workspace on Claude Platform on AWS falls under "any other platform," so unwritten data can be deleted roughly a day after the request, not three days after.

A failure of the storage for Transcripts (readable copies of prompts and responses) and Safety Correspondence (Safety Cases, Safety Notices, and your Safety Case Responses) behaves differently. While Anthropic can't write there, you don't receive Transcripts or Safety Cases in it. On Claude Platform and Claude Platform on AWS, a failure of that storage alone doesn't block requests.